**I keep seeing "user profiles" in the Claude API. Is that my developer account profile or something?**

It describes the people or organizations you serve, not you as the developer. A `UserProfile` in the Claude API is a record of an entity that a platform serves through the API. Two typical cases are an end-user of the platform's product and a company that the platform resells Claude access to, so a profile can stand for a person or for a business.

Each profile has an `id` of the form `uprof_...`. A Messages, Message Batches or token counting request can send that `id` in the `anthropic-user-profile-id` header to attribute the request to the entity, and `POST /v1/user_profiles/{user_profile_id}` changes the profile's details.